**`Betas` on `anthropic.BetaMessageNewParams` for the MCP connector**

`Betas` is a field of type `[]anthropic.AnthropicBeta` in the Anthropic Go SDK. For the MCP connector, the beta Claude API feature that lets Claude use tools from a remote MCP server, the slice holds the constant `anthropic.AnthropicBetaMCPClient2025_11_20`. The params struct is then passed to `client.Beta.Messages.New`, along with `MCPServers` and a matching `BetaMCPToolsetParam`.

```go
Betas: []anthropic.AnthropicBeta{anthropic.AnthropicBetaMCPClient2025_11_20},
```